Handing a customer problem from support to engineering, product or leadership calls for a package that those groups can read. Anthropic's Customer Support plugin builds one from three ingredients, namely the full context of the issue, the steps to reproduce it and its impact on the business. Support staff using the plugin in Cowork or Claude Code request that package with the `/escalate` slash command.